**Scheduled deployment: effect of a model retirement**

Scheduled deployments keep the agent version they already use, even after the agent is updated in Claude Managed Agents (beta). If that version relies on a model that gets retired, the next scheduled run fails. The failure isn't limited to one run, because the deployment then stops starting sessions. To prevent this, update the agent to a supported model and move the deployment to the new agent version before the retirement date on the Model deprecations page.